An operations engineer wants a small script to run whenever her project's `.env` or `.envrc` file is modified. Sometimes Claude Code edits it, sometimes she does in her editor, and sometimes a setup script rewrites it. Reacting to Claude's own edit tools catches only the first case.

Claude Code has a hook event for this, called `FileChanged`. A hook is a shell command that Claude Code runs automatically, and a `FileChanged` hook runs when a specific file changes on disk, whatever wrote it. Its `matcher` field lists literal filenames to watch, unlike tool events such as `PostToolUse`, where the matcher holds tool names. She adds this to her settings file:

```json
{
  "hooks": {
    "FileChanged": [
      {
        "matcher": ".envrc|.env",
        "hooks": [
          { "type": "command", "command": "date >> ~/env-changes.txt" }
        ]
      }
    ]
  }
}
```